**First computer use project here. The tutorial I'm following uses `computer_20251124`, and I'm calling Claude Opus 5.5 straight through the Claude API. Fine to copy it?**

Not on that platform. At the model's launch on September 22, 2026, computer use on Claude Opus 5.5 (`claude-opus-5-5`) through the Claude API required the `computer_toolset_20260801` toolset, and the earlier `computer_20251124` tool got a 400 error. Claude Models on Google Cloud (Google managed) followed the same rule.

Amazon Bedrock was the exception: `computer_20251124` kept working there with Claude Opus 5.5. A tutorial that pairs this model with the earlier tool may run on Bedrock and still fail for you, so build on `computer_toolset_20260801` instead.